**Do I need a Candid subscription to use Candid inside Claude?**

*A colleague told me the Candid connector costs extra and that I have to sign up with Candid before Claude can search anything. I already pay for Claude. Is she right?*

Not for basic search. The Candid connector, which is in beta and lets Claude look up nonprofits and foundations in Candid's data, is available to users on every paid Claude plan. Basic search is free on those plans, and it works without a separate Candid account.

Your colleague may be thinking of the advanced features. Some of those may require additional authentication, so you could be asked for an extra step if you go beyond basic search.